Microsoft Ads Skills by PaidSync.ai, a Claude marketplace plugin for Microsoft Advertising (Bing Ads), includes six skills. They are `microsoft-ads-audit`, `microsoft-campaign-build`, `microsoft-google-import-check`, `microsoft-results-recap`, `microsoft-search-terms-waste` and `microsoft-uet-conversion-check`. Each name points to a task: auditing an account, planning a Search campaign, checking a Google Ads import, recapping results, finding wasted search-term spend and checking conversion tracking.